**Q: A teammate says "self-hosted sandboxes" and "self-hosted Claude Managed Agents" are two names for one thing. Is she right?**

No, they are separate options. Self-hosted sandboxes (beta) relocate only the agent's tool execution: commands run, files live, and network egress originates in infrastructure you control instead of in Anthropic-managed cloud sandboxes. Anthropic continues to run the agent itself. The input and output of each tool call still travel to Managed Agents on Anthropic's side, because the model has to read the results before it can choose its next step.

Self-hosted Claude Managed Agents goes further and puts the whole Managed Agents service on your infrastructure, not just the sandboxes. If your goal is to have the agent's tools execute on your machines, self-hosted sandboxes cover it.